The head of a genomics group is deciding whether to recommend an AI course to her team, and she wants to know what people will be able to do afterward. The Claude Academy course AI Fluency for Scientists (beta) names three abilities. First, learners can get help analyzing sensitive data without sharing the data itself. Second, they can ask for answers in a form they can check, with the code, the assumptions and the sources shown. Third, they can hand off a whole workflow to an AI and then test whether the result deserves their trust. She can compare these three outcomes with her group's needs before asking anyone to spend the roughly 3 hours the course takes.